Federation rules in Anthropic's Workload Identity Federation, each with an ID of the form `fdrl_...`, are evaluated by that ID. The client states which rule to use when it sends the token exchange request, and Anthropic verifies that the presented JWT meets the match criteria of that rule. Anthropic performs no implicit search for a rule that fits.